Working out what is wrong with a stopped machine usually takes a larger share of mean time to repair (MTTR) than the fix itself. That is the position taken by one skill in Anthropic's Claude for Manufacturing plugin, which also notes that a plant is not producing for every minute a machine is down. The skill therefore handles the diagnosis and then preserves the finding so it is still available at the morning meeting. Its name is `breakdown-to-next-report`.